**We use Claude Code through Bedrock, and subagent progress summaries sometimes take minutes to show up. Why the delay?**

A change in Claude Code 2.1.318 may account for it. In that release, subagent progress summaries changed on Bedrock, Vertex and Foundry, and also when telemetry is off. Under any of those conditions, a summary on a cold prompt cache can now wait up to 5 minutes for the subagent's pending response. Two things have to hold for this wait: you are on one of those three providers or have telemetry off, and the prompt cache is cold. The 5 minutes is an upper limit rather than a fixed delay.